Green checkmarks fill a health panel at a ticket-resale marketplace, although its stored copy of the Claude Enterprise security results is three days old. The panel counts each access record left by the sync job as a completed sync.

Those records mark attempts. The job calls the Compliance API's Security posture endpoint, `GET /v1/compliance/organizations/{organization_id}/security_posture`. With a key for the parent organization or for a single organization on Claude Enterprise, a request records one `compliance_api_accessed` activity whether it succeeds or fails, provided it passed the key, scope and version checks without a query parameter.

The panel should judge success from the HTTP response and track the newest `evaluated_at`, the time of the evaluation, that it received. On a 503 `overloaded_error` with `error.details.error_code` of `posture_evaluation_failed`, the job should wait for `retry-after` and then retry.